The create request is the opening step of a message thread (beta) in the Claude Messages API. It looks like any normal first call, with the full conversation, `system` and `tools`, plus `"thread": {"type": "create"}`. The API then stores the conversation for a short time under the response `id`, and the stored copy includes Claude's reply. In Python, with no tools defined:

```python
import anthropic

client = anthropic.Anthropic()

first = client.beta.messages.create(
    model="claude-opus-5-6",
    max_tokens=1024,
    system="You are a support agent for Acme. Keep replies short.",
    messages=[{"role": "user", "content": "Can you help me with a return?"}],
    thread={"type": "create"},
    betas=["message-threads-2026-08-12"],
)
print(first.id)
```